**Setting, reading and removing limits on spend with the Claude API**

To put a spend limit in place through the Claude API, a client sends `POST /v1/organizations/spend_limits`, the operation called Set Spend Limit. Seeing all of the organization's limits takes a `GET` on that same path, which is List Spend Limits. One limit is reached by ID at `/v1/organizations/spend_limits/{spend_limit_id}`, where the beta Organization reference documents `GET` as Get Spend Limit and `DELETE` as Delete Spend Limit.